Worried about token spend, the maintainer of a birdwatching Q&A site considers telling Claude to reference fewer pages. Each reply comes with quotes, page names and links attached, and she assumes all of that text is metered.

For the web search tool on the Messages API, that assumption is wrong for three fields. In a citation, the object of type `web_search_result_location` attached to a `text` block, the `cited_text`, `title` and `url` values count toward neither input nor output token usage. A heavily cited answer from `claude-opus-5-6` therefore gains no tokens from those three fields, in either `input_tokens` or `output_tokens`.

The exemption names only those fields. Searches themselves are a separate item, since web search usage is charged in addition to token usage. To limit searches, she can set `max_uses` on the tool, which caps the number in a single turn.